A browser extension for quick dictionary lookups finds out by trial and error which Claude models can skip reasoning before they reply. At startup it sends a test request to each model and notes which ones reject the setting.

The Models API can report this directly. On October 15, 2026, it gained the field `capabilities.thinking.types.between_tools`, which shows whether a model accepts the following setting that turns off up-front thinking:

```
thinking: {type: "between_tools"}
```

Both endpoints return the field. `GET /v1/models` reports it for each model in the list, and `GET /v1/models/{model_id}` reports it for a single model. The extension's backend can read `capabilities.thinking.types.between_tools` and send the setting only to models that accept it, which makes the test requests unnecessary.